**The nightly task in my Claude Code project hasn't run since our admin changed some organization settings. Related?**

Check whether the **Project coordinator** setting was turned off. On Team and Enterprise plans, that setting at **Organization settings > Projects** controls Projects, the public beta feature where Claude runs your tasks as threads. While it's off, cloud scheduled tasks in a project skip their runs. A cloud scheduled task is what Claude creates when you ask for scheduled work in a project, and it runs as threads in that project.

You can spot this state in the project itself: the message box is replaced by a message such as "Project coordinator is off for your organization. Ask your admin to turn it on."